**Question: What sits between my request and Claude's answer that can block it? A teammate said "the classifier got it," and I had no idea what that meant.**

Your teammate means a safety classifier. On Claude Platform, safety classifiers are checks that run on both the requests you send and the responses that come back. If one of them declines a request, the Claude API returns a refusal. A refusal is an ordinary response object, but it carries no answer or only a piece of one.

That leaves your app with two jobs. The first is to detect the refusal, which you do by checking whether `stop_reason` equals `"refusal"`. The second is to decide what happens next. Fallback, which means sending the request to another model, usually gets the user an answer.